A general counsel with a small department wants wide coverage of business regulators rather than depth in one field, and asks a colleague what a sensible first list would be. For a broad commercial or regulatory in-house team, the Regulatory Source Catalog for the reg-feed-watcher skill in Anthropic's claude-for-legal regulatory-legal plugin suggests a starter pack. It consists of the Federal Register for all agencies of interest, SEC RSS, the CFPB, DOJ Antitrust, DOJ Main, the FCC, the DOL, a BIS page watch, OFAC email, the European Commission Press Corner and the FCA. The catalog adds IAPP and Lexology for aggregator coverage, whose items it treats as leads, not authority. BIS appears as a page watch because its news page is HTML only, and OFAC appears as email because its RSS was retired in January 2025.